**Q: StockPilot evals, R1 through R7. What do they cover?**

They cover the inventory agent's basic and routine work. In the eval suite of StockPilot, Anthropic's Code with Claude 2026 workshop on decomposing an agent, R1–R5 are lookup, list, purchase order (PO), lead times and adjust. The business outcome at stake for those five is basic correctness on reads and writes. R6 and R7 are the reorder recommendation and the 14-day forecast, and they test whether the agent orders the right amount in routine cases. The suite has 12 tasks in all; the remaining five are R8, R9 and F1–F3.